**Need one copy-pasteable TypeScript file: read a PNG from the working directory, ask Claude what's in it.**

Read the file with `fs`, convert it to a base64 string, and send it in an image block ahead of your question. This uses the Claude API through `@anthropic-ai/sdk`:

```typescript
import Anthropic from "@anthropic-ai/sdk";
import fs from "fs";

const client = new Anthropic();
const imageData = fs.readFileSync("image.png").toString("base64");

const response = await client.messages.create({
  model: "claude-opus-5-6",
  max_tokens: 16000,
  messages: [
    {
      role: "user",
      content: [
        {
          type: "image",
          source: { type: "base64", media_type: "image/png", data: imageData },
        },
        { type: "text", text: "What's in this image?" },
      ],
    },
  ],
});
```

The bare relative path resolves against the current working directory. Avoid `__dirname` in an ES module, where it is undefined and throws a `ReferenceError`. To print the reply, loop over `response.content` and check `block.type === "text"` before reading `block.text`.